**Finding out which Claude models are available**

A developer who wants to see the available Claude models sends a GET request to `/v1/models`, the endpoint called List Models. When the goal is one particular model rather than the whole list, the request goes to `/v1/models/{model_id}` instead, and that endpoint is named Get a Model. Together these two endpoints make up the Models API within the Claude API.

```
List Models:  GET /v1/models
Get a Model:  GET /v1/models/{model_id}
```